**Serving claude.ai, Desktop, mobile, Cowork and Claude Code from one server**

A developer may have users spread across Claude Code, Cowork, Claude mobile, Claude Desktop, and claude.ai, and want all of them to reach the same product through Claude. Because one shared connector infrastructure stands behind every one of these apps, Claude can connect from each of them to a server the developer hosts on the internet. That kind of server is a remote MCP server, built on the Model Context Protocol.